Daniel, a backend developer, works with Claude Code in his terminal and in VS Code while signed in with his claude.ai account. He noticed that a skill downloaded from that account contains lines that run shell commands, and he would rather none of them execute on his workstation.

In a terminal or VS Code session, the `!` commands in a synced skill's body (lines that run a shell command) can run under Claude Code's usual permission checks. The way to stop them is to turn on the `disableSkillShellExecution` setting.

Daniel should know how far that setting reaches before he enables it. It isn't limited to skills synced from claude.ai: it also stops `!` commands in the skills he wrote himself and in plugins. If his own project skill relies on a `!` command, that command stops running too.